**Annotated log: two responses from `claude-opus-5-6` in one tool loop**

A user asked an app, "What should I pack for Lands End today?" The app had defined a `get_weather` tool and logged both responses from the Claude Messages API.

*Log entry 1*

```json
{
  "id": "msg_014p7gG3wDgGV9EUtLvnow3U",
  "role": "assistant",
  "content": [
    { "type": "thinking", "thinking": "", "signature": "EosnCkYICxIMMb3L" },
    { "type": "tool_use", "id": "toolu_01T1x1fJ34qAmk2tNTrN7Up6",
      "name": "get_weather", "input": { "city": "San Francisco" } }
  ],
  "model": "claude-opus-5-6",
  "stop_reason": "tool_use",
  "usage": { "input_tokens": 610, "output_tokens": 74 }
}
```

No answer has arrived yet. Here `claude-opus-5-6` produced a thinking block, then a tool call, and halted. Because `stop_reason` is `tool_use`, the app owes the API another request containing the tool's result.

*Log entry 2*

```json
{
  "id": "msg_018gCsTGsXkYJVqYPxTgDHBU",
  "role": "assistant",
  "content": [{ "type": "text", "text": "Bring a windbreaker, sunglasses, and water." }],
  "model": "claude-opus-5-6",
  "stop_reason": "end_turn",
  "usage": { "input_tokens": 720, "output_tokens": 41 }
}
```

With the forecast supplied as a `tool_result`, the reply is a `text` block holding the packing advice. The value `end_turn` closes the loop. These are not the only two stop reasons the Messages API has, so code that reads `stop_reason` should not assume that anything other than `tool_use` means `end_turn`.

*Comparing the entries.* Both share one outline: `id`, `role: "assistant"`, `content`, `model`, `stop_reason`, and a `usage` object with `input_tokens` and `output_tokens`. Input climbed from 610 tokens to 720, because billing for the second request covers the tool definition, the question, the call and the result together. Output went from 74 tokens to 41.